**Does Claude Haiku 5.5 fall back to another model automatically?**

*Question:* I assumed every model on the Claude API reroutes a refused request on the server. I'm on Claude Haiku 5.5 and nothing gets retried. Did I miss a setting?

**Answer:** That assumption doesn't hold for every model. Claude Haiku 5.5 (`claude-haiku-5-5`) has no server-side fallback, so when it returns `stop_reason: "refusal"`, the retry is up to your application.

Two situations call for writing the retry in your own code. One is a model without server-side fallback, which is your case. The other is a need for custom logic around the retry. In both, your code detects the refusal and resends the request to a second model, such as `claude-sonnet-5-5`.